**Q: We've piled up a lot of agent sessions and it's getting hard to tell them apart. Is there some way to give them better names or labels from code? We use the Claude Agent SDK in TypeScript.**

There are two functions for this. Version 0.2.74 of the Claude Agent SDK for TypeScript added `renameSession(sessionId, title, opts?)`, which renames session files. Version 0.2.75 followed with `tagSession(sessionId, tag, opts?)`, which tags session files. Each takes the session's ID first and an optional `opts` argument last.

Version 0.2.75 also added `tag` and `createdAt` fields to the `SDKSessionInfo` type. Later, version 0.3.352 added `code: 'SESSION_NOT_FOUND'` to the errors that both functions throw for a session that was not found.